Some devices let their manufacturer install or run modified software while denying users the same access. According to the Free Software Foundation, the systematic pattern of this practice occurs in products for individuals to use, and it designed a license version to prohibit it for those products. The same license, the Foundation says, assures that patents cannot be used to make a program non-free. Both statements appear in the preamble of the GNU General Public License version 3.